Fast mode for Claude Opus 5.6 is offered on two Google Cloud options: Claude Models on Google Cloud (Anthropic managed) and Claude Models on Google Cloud (Google managed). A request asks for it with `speed: "fast"`. When fast mode isn't available for a given Claude Opus 5.6 request, that setting produces an error. Confirm where fast mode is available before you change the model ID to `claude-opus-5-6`.